**Message Batches API default for thinking blocks that fail the history check**

The Message Batches API doesn't fail an item by default when its resent thinking blocks fail Claude's history-editing check, meaning the system prompt, tool list or an earlier message changed. With `prefix_mismatch_behavior` unset, the failing blocks are dropped or, on some models, can be let through. An item ends as `errored` for this reason only when it sets the field explicitly, under beta `thinking-binding-controls-2026-08-01`:

```
thinking.block_binding.prefix_mismatch_behavior: "error"
```